Seeing `Order.model_json_schema()` inside a request is a sign that a Pydantic model stands behind the schema. In the `anthropic` Python SDK 1.x that schema can be sent through `output_config` on `client.beta.messages.create()`, and doing so is valid. Usually, though, it is preferable to skip the hand-written dict and give the class itself to the parse helper, which still accepts a type for `output_format`: `client.beta.messages.parse(..., output_format=Order)`.